A custom or local Model Context Protocol (MCP) server points a Claude Code plugin author toward stdio, the type that runs as a local process. A hosted service with OAuth points toward SSE, which stands for Server-Sent Events. Of the four types available (stdio, SSE, HTTP and ws), these two are the ones singled out in the closing guidance of the mcp-integration skill in plugin-dev.